**Q: I'm new to this. If I hook Zoho CRM up to Claude and want it to look up a contact or pull some deals, what does it use to find them?**

Four tools in the Zoho CRM listing on the Claude marketplace cover finding and reading records. The listing is an MCP (Model Context Protocol) server, which means it offers Claude named tools to call. The four are `Search_Records`, `Get_Records`, `Get_Record` and `executeCOQLQuery`. Two of the names are easy to confuse, since `Get_Record` is singular and `Get_Records` is plural, and they are listed as separate tools. The last one is spelled differently from the rest: `executeCOQLQuery` begins with a lowercase letter and has no underscores.